# Questions about environment variables and the Claude Code model allowlist

Administrators limit model choice in Claude Code with `availableModels`, a list in managed or policy settings. These answers cover how environment variables interact with it.

**Can `ANTHROPIC_MODEL` start a session on an excluded model?**
No. The allowlist applies to the main session model through every route: `ANTHROPIC_MODEL`, `ANTHROPIC_DEFAULT_MODEL`, the `--model` flag, the `model` setting, the `/model` command, and the model brought back when you resume a session.

**If `sonnet` is allowed, can I make that alias resolve to something else?**
Not to a model outside the list. The four alias variables, `ANTHROPIC_DEFAULT_SONNET_MODEL`, `ANTHROPIC_DEFAULT_OPUS_MODEL`, `ANTHROPIC_DEFAULT_HAIKU_MODEL`, and `ANTHROPIC_DEFAULT_FABLE_MODEL`, cannot redirect an allowed alias to an excluded model.

**What happens if `CLAUDE_CODE_AUTO_MODE_MODEL` names a blocked model?**
Claude Code disregards the variable. It chooses the model for its auto mode classifier requests just as it would if you had never set it.

**Does `CLAUDE_CODE_PROVIDER_MANAGED_BY_HOST` turn the allowlist off?**
Not by itself. Platforms that embed Claude Code set this variable, and when they do, the host's model configuration takes precedence over managed model settings. The managed `availableModels` allowlist is an exception to that precedence: it continues to apply unless the host provides its own.